**How RAINN built its Signal Messenger integration**

RAINN, the Rape, Abuse & Incest National Network, wanted survivors of sexual violence to reach its hotline over Signal, an encrypted messaging platform. CTO William Bondurant described the build in a Q&A with Anthropic.

**The tooling.** RAINN runs on AWS and uses Claude Code through Amazon Bedrock. Bondurant said his engineers can spin up a "council of agents" to write the code for an integration like Signal. The engineers work from a clear spec and review everything before it ships.

**The work:**

1. Start from the command-line interface (CLI) that Signal provides for developers who build connectors into support platforms.
2. Wire that CLI into AWS.
3. Pipe the conversation into RAINN's victim services console, where support specialists handle contacts.
4. Implement the redaction logic, which removes personal details from messages.

**The redaction step.** Bondurant said this part was "not a small thing to get right." If a survivor types "I live at 123 Maple Lane," RAINN has to redact and wipe that detail so it is not transmitted, logged or stored. The team built the pipeline itself, with help from Claude Code, so that personal details are redacted in real time and messages are kept from being logged or stored. Claude Code helped build the pipeline, but by Bondurant's account the redaction runs entirely inside RAINN's own system, and a survivor's message is never sent to Claude or stored by it.

**The result.** Bondurant said the full Signal integration shipped in roughly 30 days with Claude Code, and that RAINN is one of the first crisis hotlines people can contact directly over Signal.